**Metrics documentation standard in data-context-extractor**

Under the Reference File Standards of data-context-extractor, a skill in the data plugin of Anthropic's anthropics/knowledge-work-plugins repository that generates company-specific data analysis skills, metrics documentation should have five fields. Metric Name is the human-readable name. Definition is a plain English explanation. Formula is the exact calculation with column references. Source Table(s) says where the data comes from. Caveats records edge cases, exclusions and gotchas.